Ten minutes before a joint workshop, Kenji, a marketing manager, needs to open a partner agency's organization in Claude Desktop. His administrator has just permitted it. Kenji, who is signed in to his own company's organization, closed the app's window and brought it back, and the agency still appears as restricted.

Closing the window isn't enough. To get a change to a device sooner, a user who is signed in to the organization there should quit Claude Desktop and open it again. This applies to both Enterprise Admin Console controls for the account block: the **Block other accounts after a member signs in** switch and the **Allowed organizations** list. Kenji quits the app completely and relaunches it. On standard Claude Desktop earlier than 6.28899.2, he might need to quit and open it twice. The shortcut doesn't work on a device where a blocked account is signed in.